**The `Authorization` header on cross-host redirects**

The `Authorization` header carries the credential on Claude's requests to an MCP (Model Context Protocol) connector. Claude drops this header when the registered server URL redirects to another hostname and it follows the redirect. The redirect target therefore receives an unauthenticated request and returns `401`, and the connection fails with "Authorization with the MCP server failed." The fix is to register the URL that the server actually listens on.